`--capacity <N>` is a flag of `claude remote-control`, the server mode of Claude Code's Remote Control feature, which lets claude.ai/code and the Claude mobile app reach sessions on your machine. It sets the maximum number of concurrent sessions, and its default is 32. The flag cannot be used with `--spawn=session`, the single-session mode that serves exactly one session.

```bash
claude remote-control --capacity 8
```